**Q: Does Amazon Bedrock have its own way to check if a customer qualifies for Enterprise Frontier Safeguards? I need the current list version from Python.**

The eligibility check for Enterprise Frontier Safeguards (EFS) on Bedrock is the same one used on Claude Platform. Start by fetching the ID of Anthropic's newest eligibility list through the beta namespace of the Anthropic Python SDK:

```python
client = anthropic.Anthropic()

page = client.beta.user_profiles.eligibility_lists.list(
    policy="efs_edc_20261119",
    limit=1,
)

for version in page.data:
    print(version.id, version.file.size_bytes, version.file.sha256)
```

Each entry in `page.data` carries an `id`, along with `file.size_bytes` and `file.sha256`. The ID begins with `elst_`. Keep it, because you supply it when you create the end customer's user profile and attest that they are on the list.